**Q: Is there a worked example of teardown order for a vault-backed Claude Managed Agents session? Not sure what goes first.**

The Claude Cookbook's Managed Agents production tutorial, published April 8, 2026, ends with one in Python. It waits for the session to be idle, then archives the session, the environment, the agent, the vault credential and finally the vault:

```python
from utilities import wait_for_idle_status

wait_for_idle_status(client, session.id)
client.beta.sessions.archive(session.id)
client.beta.environments.archive(env.id)
client.beta.agents.archive(agent.id)
client.beta.vaults.credentials.archive(credential.id, vault_id=vault.id)
client.beta.vaults.archive(vault.id)
```

`wait_for_idle_status` is a helper from the cookbook's own `utilities` module, imported separately from the `anthropic` package. The credential precedes the vault, which stores per-user credentials, because archiving a vault does not automatically archive the credentials in it.